**`DANGEROUSLY_OMIT_AUTH`**

`DANGEROUSLY_OMIT_AUTH` removes the API token guard from the MCP Inspector (v2) web backend completely:

```
DANGEROUSLY_OMIT_AUTH=true
```

With auth off, anything that can reach the port can spawn processes as you and use any OAuth token the Inspector holds. Only `true` or `1` disables auth. Every other value, `false` included, leaves it on. The setting must never be combined with a non-loopback bind.